The pitch-deck skill in Anthropic's financial-services repository addresses data that appears on more than one slide of an investment banking deck. It tells Claude to use identical figures, formatting and terminology wherever that data shows up. If a metric is updated on one slide, every other occurrence is to be updated as well. During validation, Claude is directed to cross-reference the slides so that mismatches are caught.